**Tearing down a test workspace for good**

*So we spun up a throwaway workspace on Claude Platform on AWS for a demo, and now I'd like it gone permanently. What's the call?*

A hard delete isn't available, because workspaces support only archiving. The IAM action is `ArchiveWorkspace`, which authorizes `POST /v1/organizations/workspaces/{id}/archive`.

This matters for protective policies as well as for cleanup. Denying `aws-external-anthropic:Delete*` does not block `ArchiveWorkspace`, so that deny won't keep your production workspaces from being archived. To shut off every write route under `/v1/organizations/workspaces`, deny all three write actions: `CreateWorkspace`, `UpdateWorkspace`, and `ArchiveWorkspace`.